**The `link_preview` and `unsupported` blocks in Notion**

`link_preview` and `unsupported` are two read-only block types in the Notion API. A `link_preview` has the payload `{url}` and cannot be created via the API. An `unsupported` block has the empty payload `{}` and acts as a placeholder for a block type that the API can't represent, such as some templates, buttons and AI blocks. The notion-api skill in Anthropic's claude-tag-plugins repository lists both with these limits.